A new hire, Dana, wants a weekly dependency check to run in the cloud against her company's repository. She sets it up from the terminal and gets a note about repository access that she did not expect.

Dana created a Claude Code cloud scheduled task, a saved prompt plus repositories that runs automatically (research preview). These tasks need GitHub access in order to clone repositories. When she creates one with `/schedule` in the CLI, Claude checks whether her account has GitHub access for the repository she ran the command from. If it does not, Claude adds a setup note naming how to grant it.

There are two ways to grant that access. Dana's company is on the Team plan, and on Team and Enterprise plans an Owner of the Claude organization has to turn on each method before members can use it. If the method she wants is off, she asks an Owner.